**Why a resumed Claude stream repeats its opening words**

Text that a user has already seen can arrive a second time when a turn is resumed, because the resuming request streams the unfinished block from its beginning and not from the cut. This is how Claude's Resumable Messages beta works. A chat interface should leave out the repeated part if it is already on screen. The flag that identifies it is `replayed` on `content_block_delta`, which is `true` for output that the paused response returned and `false` for anything new:

```json
{"type": "content_block_delta", "index": 0, "replayed": true, "delta": {"type": "text_delta", "text": "An ind"}}
```